Monday's setup worked well for a genealogy website's data-migration agent, but a colleague plans to edit its instructions on Wednesday. The developer wants the remaining batches to run on Monday's definition, and has been considering a duplicate agent as a frozen copy.

No copy is needed. Agents in Claude Managed Agents are versioned: an update that changes an agent creates a new version, and each version is immutable. In Go, a session can name a specific one through the `OfBetaManagedAgentsAgent` variant of `anthropic.BetaSessionNewParamsAgentUnion`:

```go
Agent: anthropic.BetaSessionNewParamsAgentUnion{
    OfBetaManagedAgentsAgent: &anthropic.BetaManagedAgentsAgentParams{
        ID:      agent.ID,
        Version: anthropic.Int(agent.Version),
    },
},
```

The session then runs on that exact agent version, so the developer keeps Monday's version number and passes it for each batch. In Go SDK 2.16.0 and earlier, the field is named `OfBetaManagedAgentsAgents`.